**Design note: a session status bar for a TypeScript Agent SDK app**

The status bar has four indicators. Each one takes its value from fields that Claude Code reports on SDK messages, mostly on `SDKResultMessage`.

**Speed.** The indicator shows `fast_mode_state`, which is `"on"`, `"off"` or `"cooldown"`. It can be filled in before the first turn, because `fast_mode_state` and `fast_mode_disabled_reason` (Claude Code v2.1.219 or later) also appear on `SDKSystemMessage` and `SDKControlInitializeResponse`. The cooldown label must not depend on a reason code. After a fast mode rate limit, Claude Code reports `"cooldown"` without one and re-enables fast mode once the cooldown expires.

**Waiting messages.** The bar displays `queued_turn_count` when a result includes it. The number covers messages that the app sent with `origin: { kind: "human" }` and that were still waiting when the result was produced.

**Sign-in.** `credential_expires_at` is an ISO 8601 timestamp. It gives the expected end of the stored claude.ai login or the Enterprise Admin Console sign-in, whichever is earlier. Since the login can end as much as three days ahead of its date, the warning should appear more than three days before the timestamp. The indicator stays hidden when the field is absent, which happens with other credentials or when no date is known. The field requires Agent SDK v0.3.318, or v0.3.347 for the Admin Console sign-in.

**Startup.** When Claude Code hits a known startup failure, it writes an `error_during_execution` result and then exits. On Agent SDK v0.3.274 or later, the bar shows that result's `startup_failure_reason`, which tells why Claude Code refused to start.

Pinning Agent SDK v0.3.347 or later meets every version requirement listed here.